**Can I load-test over a connection I already have open in mcpdo?**

I've got an mcpdo connection named `@my-server` open. Do I have to switch to `mcp-inspector --cli` and reconnect to run a load test?

There's no need. mcpdo is one of the MCP Inspector's three load testing front ends, and it runs the test inside its daemon against the open connection. For 20 calls in flight over 30 seconds:

```bash
mcpdo @my-server tools/call search query:=mcp --load --load-concurrency 20 --load-duration 30
```

The syntax differs a little from the CLI: the tool name `search` follows `tools/call` directly, and the argument is written `query:=mcp`. The `--load-concurrency` and `--load-duration` flags mean the same thing as they do in the CLI.